TELUS's implementation of Claude, as described in Anthropic's customer story, has two dimensions. The first is software development, where developers use Claude through tools like GitHub Copilot, Cline and Claude Code. The second is custom AI solutions, which team members in every department build through Fuel iX, TELUS's generative AI platform. Examples include solutions for accessing HR policies, real-time translation, brand guidelines and conversation coaches.